**Adding a tool to a Claude tool-use loop (Python, Vertex AI)**

`run_conversation` and `run_tool` are the two functions you edit to add a tool in the Python code of the Claude Academy course on Claude with Google Cloud's Vertex AI. Once the core tool-handling infrastructure exists, a new tool takes three steps: add its schema to the `tools` list in `run_conversation`, add a case for it in the `run_tool` dispatcher, and implement the tool function itself.

```python
# in run_conversation
response = chat(messages, tools=[
    get_current_datetime_schema,
    add_duration_to_datetime_schema,
    set_reminder_schema
])

# in run_tool
    elif tool_name == "set_reminder":
        return set_reminder(**tool_input)
```